**Claude Code plugin auto-update: when it runs**

Plugin auto-update in Claude Code is a background pass that runs in interactive sessions. Your first message triggers it: after you send that message, Claude Code waits a random delay of up to ten minutes. The pass then refreshes every marketplace (a catalog that plugins are installed from) that has auto-update on, and it updates the plugins installed from those marketplaces on disk. The new files reach a session that is already running when you run `/reload-plugins`, or by the next start of Claude Code.